Duplicate spreadsheet tabs keep appearing at a car-rental company. Its script adds a results tab each time it hears that the agent's bulk damage-report job is under way, and some jobs now have two or three tabs.

Each job is a dynamic workflow run in Claude Managed Agents (beta), and the script listens for `workflow_run.status_running`. That event is sent when the run starts to execute, which can be a while after `workflow_run.created`. It is sent again on each resume after a pause at the session budget, the session's spending cap. One-time setup therefore needs a guard keyed on the run, as in this Python handler, where `add_tab` is the company's own function:

```python
seen = set()

def on_status_running(event: dict):
    run_id = event["workflow_run_id"]
    if run_id not in seen:
        seen.add(run_id)
        add_tab(run_id)
```

The event is not a complete count of resumes either, because a resume after an interrupt might not send it.